`UntitledSingleSelectEnumSchema` is the Model Context Protocol (MCP) elicitation schema, version 2026-07-28, for a form field where the user picks one value and the options have no display titles. It requires `type: "string"` and `enum`, an array of string values to choose from. `title`, `description` and `default` are optional.

```json
{
  "type": "string",
  "title": "Color Selection",
  "description": "Choose your favorite color",
  "enum": ["Red", "Green", "Blue"],
  "default": "Red"
}
```